To cut a reply short in Claude Desktop and get a new message through, a user has had two routes since v1.52386.0, released 2026-09-10. Pressing Cmd/Ctrl+Enter delivers the message immediately and interrupts the turn in progress. A message sent normally during a reply waits in the conversation and looks already sent, and the first message in that line carries a control that ends the reply and puts it next, labeled Send now.